**Turning on memory for a Claude Enterprise migration**

Memory can be switched on at two points when Claude Desktop moves from a cloud provider to Claude Enterprise. If IT requests it up front, the user opens claude.ai in a browser, signs in with their company account, and enables memory in settings ahead of the migration steps. Otherwise they enable it after signing in, if it's still off. Memory must be on for the user to add **Notes from Cowork** to it.